**For an `ant` CLI admin session I ran `unset ANTHROPIC_API_KEY` and exported `ANTHROPIC_AUTH_TOKEN`. Have I removed my API key from every terminal?**

No. The `unset` and `export` commands changed environment variables only in the shell where you ran them. There are two ways to undo them:

- Close that shell.
- Keep the shell, unset the token, and set `ANTHROPIC_API_KEY` again if you use it.

```bash
unset ANTHROPIC_AUTH_TOKEN
export ANTHROPIC_API_KEY=sk-ant-api03-...
```

One change from the session does reach other shells: `ant auth login --profile admin --admin` made `admin` the CLI's active profile. Undo that separately by switching back, for example with `ant profile activate default`, or with `ant auth logout --all` if you have no other profile.